**Every-request failure of a saved Claude API session**

An every-request failure means the edit that breaks preserved thinking is stored in the session's own history. Two remedies restore it: sending `prefix_mismatch_behavior: "drop_block"` (beta `thinking-binding-controls-2026-08-01`) on all of the session's requests, or stripping the invalid `thinking` and `redacted_thinking` blocks by hand. Thinking produced afterward stays valid as long as nothing before it changes again. The edit itself still has to be found, or new sessions will hit it.